`email-agent/agent/CLAUDE.MD` is a project file in the email-agent demo, part of Anthropic's GitHub repository anthropics/claude-agent-sdk-demos. Its title is "Email Agent Subagent Selection Guide". The file helps the demo's agent pick the appropriate subagent, meaning a specialized helper agent, for an email-related task. According to its overview, each subagent is specialized for specific types of operations and follows a distinct workflow. The demo itself is an email client powered by Claude and the Claude Code SDK, intended for local development only.